# Decision guide: which exception should new code in anthropic-sdk-ruby raise?

The CLAUDE.md file of the Anthropic SDK for Ruby sets a general rule for contributors. New code reuses the existing error types instead of adding new ones or raising a bare `StandardError` or `RuntimeError` for an SDK condition, and it keeps the original exception as `cause`. The questions below apply that rule.

**Did the caller pass a bad argument or option combination at a public entry point?** Raise `ArgumentError`. It lies deliberately outside the SDK's error family.

**Is the caller asking a platform client for a resource it can't offer?** Raise `NotImplementedError`, which is likewise outside the family.

**Did a tool throw inside the tool runner?** That is not an SDK failure. The exception becomes a `tool_result` with `is_error: true` that goes to the model.

**Is it an HTTP error response?** Leave the mapping from status to class to `APIStatusError.for`.

**Did a typed reader receive a value that doesn't fit the model?** `ConversionError` covers this. Its message directs the caller to `Model[:field]` for the raw value, and `cause` holds the underlying error.

**Does the problem lie in credentials or configuration?** `ConfigurationError` serves that layer.

**Does the feature already have its own type?** Some do, placed next to the feature where a family of failures deserves one: `Credentials::WorkloadIdentityError`, `APIResponse::ConsumedBodyError` and `AccumulationError` for the session accumulator.

Everything the SDK raises on its own behalf derives from `Anthropic::Errors::Error` in `lib/anthropic/errors.rb`, which is what allows callers to rescue the family with one clause.